Site supervisors at a construction firm ask a tablet assistant about demolition procedures. It runs Claude through Microsoft Foundry, and the developer must choose which deployment answers when the quick one declines. His first idea is the regular version of the same model.

On Microsoft Foundry, fast mode has its own model IDs, so the name of the fallback deserves attention. Each fallback should meet two conditions: it names a deployment of a different model, and that model ID has no `-fast`. The regular version of the model that refused meets only the second condition, so he should pick another model.

This guidance covers client-side fallback, where SDK middleware resends a refused request to another model, and any retry the developer writes himself.